**Q: What exactly goes in `issuer_url` for Entra? My decoded managed identity token says `"ver": "2.0"`.**

For Microsoft Entra v2.0 tokens, the Anthropic federation issuer used for Claude API access takes this URL, with your own tenant ID filled in:

```json
"issuer_url": "https://login.microsoftonline.com/<TENANT_ID>/v2.0"
```

It must match the token's `iss` claim exactly. In the Claude Console's **Connect workload** wizard, you get it by picking **v2.0 (login.microsoftonline.com)** in the **Token issuer** selector of the **Microsoft Entra** tile.

Make that selection deliberately, because the selector defaults to v1. That default is there for tenants whose existing app registrations emit v1.0 tokens.